`GetSharingConnQuality` is the Zoom Meeting SDK for Windows method for screen sharing connection quality, measured for the local user. The meeting service returns a `ConnectionQuality` enum value for the share being sent when the argument is `true`, and for the share being received when it is `false`. The Zoom plugin's service quality example lists a two-part requirement: at least 2 users in the session, with at least one sharing their screen.

```cpp
// Get quality of screen share YOU ARE SENDING
ConnectionQuality sentQuality = meetingService->GetSharingConnQuality(true);

// Get quality of screen share YOU ARE RECEIVING
ConnectionQuality receivedQuality = meetingService->GetSharingConnQuality(false);
```